A genealogy research assistant runs staging and production, each with its own published list of public keys. During a release, the developer finds a token whose header points to a staging key while the app is checked against the production list. That list also holds an old key with no identifier.

Claude Platform OAuth (beta) has rules for both findings. A client assertion is the JWT that the identity provider signs to authenticate the app, and the JWKS is the provider's key set. The assertion header's `kid` must name a key in that JWKS. If the named key declares an `alg`, it must be the algorithm that signed the assertion. Every signing key in the JWKS needs a `kid`, and a single key without one makes the whole set unusable. She signs with a production key and gives the old key a `kid` or removes it.